Whenever developers run out of their AI allowance, they ask in random chat channels how to get more. Noor, who runs IT support, wants the instructions to appear at the moment someone is stopped.

The Claude apps gateway has a setting for this, `admin.blocked_message`. When a developer goes over a spend cap, the gateway rejects the request with status `429` and appends Noor's text to its message. Claude Code then shows the gateway's `429` message to the developer, including that text. On a gateway server running v2.1.319 or later, with a cap above `"0"`, it looks like this:

```text
spend limit reached · resets Dec 1 · request an increase at https://go.example.com/claude-limits
```

The part after the reset date is Noor's own wording. A `"0"` cap isn't lifted by a reset, so its message carries no date.